Two engineers at a sports-coaching startup disagree about their Windows app. One wants to put the coach's video on screen with as little work as possible. The other wants the picture data itself so he can process each frame.

The Zoom Video SDK for Windows offers a path for each, according to the video-sdk/windows skill in the partner-built Zoom plugin. With the Canvas API, the SDK renders the video to the application's HWND, the handle of a window in the app, and the skill marks this path as recommended. With the Raw Data Pipe, the application receives YUV frames itself, and the skill marks this path as advanced. The first engineer's goal fits the Canvas API, and the second's fits the Raw Data Pipe. The skill compares them in `concepts/canvas-vs-raw-data.md` and covers YUV420 frame capture in `examples/raw-video-capture.md`.